The request header `anthropic-workspace-id` takes a workspace ID as its value. It applies when the Anthropic Python SDK authenticates to the Claude API with a key scoped to the organization, specifically a personal key or a service account key with that scope. Requests made with such a key should set the header. The Python SDK also provides an option for selecting the workspace on a per-request basis.